**Check what a helper puts in the block before adding a status**

Before you attach a running or failed state to a tool result for Claude, find out which fields your SDK's helper has already filled in. A helper that marks the result as an error, such as `error_result()` in the Rust SDK, produces a block that has no room for that state. The fix is to assemble the `tool_result` block by hand. The underlying Messages API rule is that one block may hold `status`, the async tools field for calls answered early and finished later, or `is_error`, but never both.